Organization reports in Claude Academy, including the CSV download, don't show admins what users asked Claude. The reports list the courses each user enrolled in and their status. They identify the user by email address or Claude account ID, and they give the dates on which the user enrolled, finished, and earned a badge.